**Q: Working Group sponsor vs. Core Maintainer sponsor for an MCP SEP: what actually differs?**

The difference comes before upstream submission. Under SEP-3398, the Model Context Protocol release-cycle proposal accepted 2026-10-14, a SEP (MCP proposal) sponsored by a Working Group gains a group approval stage. A SEP sponsored by the Core Maintainer group may proceed directly to upstream submission. Both paths use a seasonal Core Maintainer review window, and both face the same review and acceptance requirements. The named sponsor also stays accountable for the proposal's status and implementation duties, so group sponsorship doesn't leave those responsibilities unassigned.